Getting single-cell data ready, picking a model and training it each have a helper function in the scvi-tools skill of Anthropic's bio-research plugin. Quality control, highly variable gene selection and layer setup are the job of `prepare_adata()`. A suggestion for the best model comes from `auto_select_model()`. Training an scVI or an scANVI model goes through `train_scvi()`, which covers both despite its name. The three functions are imported from `scripts/model_utils.py`.